A code review bot has two helper agents, called "Agent A" and "Agent B", and the lead agent keeps sending test-writing jobs to the reviewer.

In a Claude Managed Agents multiagent session (beta), the lead is the coordinator and the agents it may delegate to form its roster. The coordinator chooses whom to spawn from each roster entry's `name` and `description`, so those fields should be written for it to read. They should say what the agent is good at and what to hand it. With the Python SDK:

```python
test_writer = client.beta.agents.create(
    name="Test writer",
    description="Writes and runs tests. Give it the module path, the behavior to pin down, and the test command; it adds test files, runs them, and reports results with output.",
    model="claude-sonnet-5-6",
    system="Write focused tests for the behavior you are given, run them, and report pass/fail.",
    tools=[{"type": "agent_toolset_20260401"}],
)
```

This description covers the skill, the inputs to supply and the output to expect.